A nonprofit's only attorney is drafting a letter to a landlord. Her director remembers a phone call in which repairs were promised, but no record has turned up, and she has not yet researched the governing statute.

The `/demand-draft` skill in Anthropic's claude-for-legal repository (litigation-legal plugin) has a rule for each gap. Every factual assertion in a demand letter must map to a document, date or witness. A claim that cannot be verified yet, such as the phone call, is marked `[VERIFY: specific claim]`.

For the law, the skill tells Claude to put `[CITE: statute/section/case]` wherever legal authority belongs and not to invent citations. If the attorney supplied authorities in the intake, Claude is to use them faithfully. The skill treats placeholders and intake citations alike as unverified until a human runs them through a citator, and it warns that fabricated or misquoted citations have resulted in sanctions.